Watching for refusals won't give a platform a complete list of customers whose user profiles lack approval. With Enterprise Frontier Safeguards (EFS) turned on in a Claude Platform workspace, Anthropic might let some of those profiles' requests pass. EFS keeps applying in that case, and the bucket of the workspace stores the safety data for them. For this reason, finding unapproved user profiles is not a job for the 400 approval errors like `storage_not_approved`.